An accountant used to email his month-end checklist to junior staff, who edited their copies and kept using outdated ones. On a Claude Team or Enterprise plan, sharing the checklist as a skill (a packaged workflow that Claude can use) addresses both problems.

Shared skills are view-only. Recipients can enable and use the skill, but they can't edit its contents. When the accountant updates the skill, recipients automatically get the updated version the next time they use it, so he doesn't need to send anything again.

He also controls who keeps access. He can remove a person's access at any time, for example when someone moves to another department. If a recipient leaves the organization, access is removed automatically.